**Q: One MCP client logs in to my protected server without trouble, but another won't even begin the OAuth flow. Since one works, the server side must be fine, right?**

Not necessarily. Model Context Protocol (MCP) clients differ on one field of the authorization server metadata, the document that describes the authorization server's endpoints and capabilities. Some clients work when `code_challenge_methods_supported` is missing, and others refuse to connect.

Open the metadata URL (the setting named `METADATA_URL` in the example servers of the MCP authorization guide) and check two things:

1. The document contains `code_challenge_methods_supported`.
2. Its `issuer` matches the issuer in your MCP server's Protected Resource Metadata (PRM) document.

Both checks apply whenever a client refuses to start the flow.